**Q: I'm graduating soon. I assume the law-student plugin's exam-forecast skill is what I'd use to figure out what to emphasize for the bar exam?**

No, it is the wrong tool for that. The exam-forecast skill in Anthropic's claude-for-legal repository is meant for class-specific finals: it analyzes past exams from a professor and combines the patterns with the current course syllabus. Its integration notes describe it as irrelevant for bar prep. Bar preparation in the plugin belongs to bar-prep-questions, and the exam-forecast skill notes that bar prep has its own forecast model. Use exam-forecast for a particular class's final rather than for the bar.